Building an onboarding and offboarding flow for a real estate agency, Dmitri generated his Zoom Phone permission strings from a pattern: the same resource name for giving an agent a plan, changing it and taking it away. He wants to check that the pattern holds.

It breaks on removal. The granular scopes reference of the Zoom plugin in Anthropic's knowledge-work-plugins repository, which maps Zoom API endpoints to OAuth permission strings, names the calling plan resource in two ways. "Assign calling plan to a user" uses `phone:write:calling_plan` and "Update user's calling plan" uses `phone:update:calling_plan`, but "Unassign user's calling plan" uses `phone:delete:users_calling_plan`, with `users_` in front.

All three exist unsuffixed and with `:admin` or `:master`. In `:admin` form, Dmitri's corrected list reads:

```
phone:write:calling_plan:admin
phone:update:calling_plan:admin
phone:delete:users_calling_plan:admin
```